Weeks after a test run, a developer at a landscaping-design firm can still open the full conversation history of the agent that drafts planting schedules. This surprises her, because the firm's ordinary API calls leave no stored prompts at Anthropic.

The agent runs on Claude Managed Agents, which is a stateful resource: session transcripts persist until the customer deletes them. Legacy zero data retention (Legacy ZDR), the arrangement under which Anthropic does not store prompts or responses at rest after responding except to comply with law or combat misuse, does not cover it. She has two paths. She can keep the current setup and delete transcripts when they are no longer useful. Or she can use self-hosted Claude Managed Agents, the one exception to this exclusion, where the firm stores the transcripts itself.